A monitoring script at a solar-panel installer holds one constant for "Anthropic's AWS account," and it flags every Anthropic call to the company's encryption key as foreign. The company's quoting assistant runs in a Claude Platform workspace with Enterprise Frontier Safeguards (EFS, in beta), using an Amazon S3 bucket and a customer-managed key. Anthropic reaches those two resources from different accounts, so the script needs two values.

| What AWS CloudTrail shows | Expected account |
| --- | --- |
| `AssumeRole` calls into the IAM roles that the bucket setup created | `804820989669`, as named in the Claude Console's setup files |
| Calls to the customer-managed key | `915198916910` |

The `AssumeRole` calls are read in **Event history** in `us-east-2`. Key calls also carry a `userIdentity.principalId` ending in `:anthropic-cmek`. Unexpected callers go to the Anthropic account team.